**Test plan for a wrapper around `agents.update()`**

Our internal tool edits Claude Managed Agents (beta) agents. These cases confirm that it sends what the API's rules for the `multiagent` block require. Each fixture agent already stores a `multiagent_20261001` block, whose `workflows` member controls dynamic workflows (runs the agent starts to split work among many agents).

| Case | The update sends | Expected stored result |
|---|---|---|
| 1 | No `multiagent` at all | The block is untouched |
| 2 | `multiagent` of a different type | The whole block is replaced |
| 3 | Same type, `workflows` omitted | A level-by-level merge, with `workflows` unchanged |
| 4 | Same type, `workflows: null` | `workflows` and all keys inside it reset to defaults, so workflows are enabled |
| 5 | Same type, a `predefined_agents` list of one agent over a stored list of three | Only the one agent remains |
| 6 | Same type, `workflows: {"type": "disabled"}` | Workflows are off until an update enables them |

Case 4 guards against a likely bug, in which the tool's "off" option emits `null`. Because enabled is the default, that request never disables anything. The "off" option must produce case 6.

**Case 7: switching back on.** Starting from the result of case 6, send `workflows` with `type` set to `enabled`. A member whose `type` differs from the stored one is swapped out whole, with no merge, so assert that the request carries its `inline_agents` and `predefined_agents`.

**Lint rule for every merge case.** Each object in the payload must include its own `type`, including nested ones:

```json
{"multiagent": {"type": "multiagent_20261001", "workflows": {"type": "disabled"}}}
```